A trainer for a university's enrollment help desk keeps hearing staff say "the button on the left, no, lower" to confused applicants. She wants to know whether staff can mark up the page they are viewing together, and which marking options she should cover in training.

The Zoom Cobrowse SDK, a JavaScript library that lets a support agent see a customer's browser activity live, includes annotation tools for this. The `zoom-cobrowse-sdk` skill, part of the partner-built Zoom plugin in Anthropic's knowledge-work-plugins repository, lists them as drawing, highlighting, a vanishing pen, a rectangle and a color picker. A staff member could highlight a field or put a rectangle around the right button rather than describing its position aloud. For implementation, the skill points developers to its Annotation Tools guide at `examples/annotations.md`, which covers drawing, highlighting and pointer tools.